**Q: I created a project called "Budget" on my new computer, and my export zip has a "Budget" too. Merging is the safe choice, isn't it?**

Here, **Keep separate** is the option that keeps the imported project whole. In Claude Desktop for Claude for Government, when a project you created yourself on the new computer has the same name as one in the zip file, the **Duplicates** step lists it after the import finishes.

In that step, **Merge into existing** moves the imported project's chats and memory into your project. It leaves the imported files in a folder outside your project, and it drops the imported instructions if your project has its own.